**Getting Claude Code to open explanations with a diagram**

To have Claude show structure visually before describing it, while writing code as it normally does, save a Markdown file that pairs a few metadata lines with plain-language instructions:

```markdown
---
name: Diagrams first
description: Lead every explanation with a diagram
keep-coding-instructions: true
---

When explaining code, architecture, or data flow, start with a Mermaid diagram showing the structure, then explain in prose.
```

The lines between the `---` markers are frontmatter. The third of them retains Claude Code's software engineering instructions, and the sentence below tells Claude what to do. In Claude Code this file is a custom output style, named "Diagrams first" by its `name` field.